**Enable advanced AI capabilities and data sharing: effect on Claude Opus 5.5**

**Enable advanced AI capabilities** and data sharing are two settings that can be on for a model in a project on Google Cloud's Agent Platform (formerly Vertex AI). While either one is on for Claude Opus 5.5, requests to that model can be stored. As a result, pointing Claude Code at Claude Opus 5.5 does not by itself give the project zero data retention. Both settings must be turned off and the Anthropic account team must confirm the result. A project with Cyber Verification Program access should ask its account team before changing either setting.